A backend developer has a feature that touches three services at once, plus a half-finished code change already under review where she would welcome help. She wonders whether an autonomous coding agent could handle either job. Delivery Hero's roadmap for Herogen, its autonomous software delivery agent, listed both. As described in the Claude customer story, the planned work had three items. The first was coordinating changes across multiple connected services. The second was Slack integration for handing work over to humans. The third was letting engineers call Herogen into existing pull requests, which are proposed code changes awaiting review. These were roadmap items, not finished features. At the time, Herogen took tasks assigned through Jira, wrote the code, ran and iterated on tests, and submitted its own pull request.